**Q: How does the Claude Code team categorize the artifacts it has Claude make?**

The team finds that artifacts, meaning anything Claude makes for you, typically fall into two buckets. Kevin Martin describes them in the December 16, 2026 article "How the Claude Code team uses Artifacts":

1. **Ephemeral artifacts** are useful for a short period of time, are not maintained, and are disregarded as time passes.
2. **Living artifacts** provide lasting value over long periods, are frequently maintained or connected to live data, and are referenced or viewed often.

The categories are not fixed for an artifact's whole life. The team makes plenty of both kinds and says that an artifact sometimes starts as one kind and drifts into the other.